**What turns the proxy image into a provisioner**

Provisioning an MCP tunnel, a Claude Platform research preview, needs no separate image in the Docker Compose file for programmatic access. The digest-pinned `us-docker.pkg.dev/anthropic-public-registry/images/mcp-proxy` image that runs the `mcp-proxy` service is reused with different settings. Its entrypoint becomes `["/setup"]`, the volume line is `./data:/data` where the proxy has `./data:/data:ro`, and `profiles: ["setup"]` is added. The service defined this way is called `setup`.

```yaml
entrypoint: ["/setup"]
profiles: ["setup"]
```